`/status` in Claude Code confirms whether a session is routed to a cloud provider through an LLM gateway, the proxy an organization places in front of the model provider. Launch `claude` from the same shell in which the provider's environment variables were set, then run the command. With the Amazon Bedrock variables, the **Status** tab lists rows like these:

```text
API provider: Amazon Bedrock
Bedrock base URL: https://llm-gateway.example.com/bedrock
AWS auth skipped
```

A missing base URL row means the variable never reached the session.